No separate language-server installation is required to get Swift code intelligence in Claude Code, provided Swift itself is installed on the system. The reason is that the Swift toolchain already includes the server in question, SourceKit-LSP, which is the Apple language server that the Swift LSP plugin integrates with Claude Code.